**Q: How often should `docket-watcher` run?**

The README for `docket-watcher`, the court-docket monitoring template in Anthropic's anthropics/claude-for-legal repository, recommends a weekly run for most matters. It recommends a daily run for a matter that meets any one of three conditions: the matter has a hearing inside 14 days, it is in a `trial` or late-`discovery` posture, or it is marked `risk: critical`.

For example, a matter with a hearing inside 14 days belongs on the daily schedule even if it is not `risk: critical`. The deploying team sets the schedule itself, as one of the adaptation steps that the README requires before the template will work in production.